**I cleaned up a Claude Code worktree with `git worktree remove`. Git keeps the branch, so my unmerged commits are safe if I start a worktree with the same name later, right?**

They are not safe. When you remove a worktree with `git worktree remove` and later pass the same name to `--worktree`, Claude Code overwrites the `worktree-<name>` branch, and it does so without checking whether that branch holds unmerged commits. For a worktree named `feature-auth`, the branch at risk is `worktree-feature-auth`. Push or merge those commits before you reuse the name.

If the overwrite has already happened and commits are missing, ask Claude to search for them with this command:

```bash
git fsck --no-reflogs
```